`--foundry-base-url`, also available as `ANTHROPIC_FOUNDRY_BASE_URL`, sends the `ant` CLI's requests for Claude in Microsoft Foundry to a different URL. It is set in place of the resource name, and the URL has to include the `/anthropic` path. The ordinary `--base-url` flag and `ANTHROPIC_BASE_URL` variable can't do this job, since `ant` sends Foundry credentials only to the Foundry resource. `ANTHROPIC_CUSTOM_HEADERS` is likewise not applied on Foundry.